**A half-written word in the response**

Say a paused turn breaks off at "An ind", partway through a word. The Claude API reports that fragment so the application can see it, but copying it into the `messages` of the next request is a mistake: the resumption token already stands for the unfinished block. The fragment looks like this:

```json
{ "type": "incomplete_text", "text": "An ind", "citations": null }
```

It sits in `incomplete_content`, an information-only field of paused responses in Resumable Messages (beta header `resumption-2026-10-08`).